Someone browsing the Claude marketplace on claude.com for a plugin that covers Prometheus, Grafana, Sentry, Bandit and input validation security will find those five subjects named together in a single listing. That listing groups them under "Arch", meaning architecture topics, and shows the "Anthropic verified" mark. The plugin in question is called Pyvar Arch Observability.